**We plan to create extra keys so each worker gets its own Compliance API rate limit. Will that raise our throughput?**

It won't, because the limit is not per key. The Compliance API allows 600 requests per minute for each parent organization, and that single budget is drawn down by every key beneath the parent: Compliance Access Keys and the Admin API keys of all linked organizations alike. It also spans every `/v1/compliance/*` endpoint, so spreading calls over different paths gains nothing.

A standalone Claude Console organization has no parent, so there the 600 requests belong to the organization itself and its Admin API keys share them. If your integration needs more, contact your Anthropic representative about a higher limit.